Until the Compliance API is enabled for the parent organization, requests for a linked organization's Security posture results are rejected. So are requests that omit the `anthropic-version` header or send an invalid value in it, and requests that add any query parameter, since `GET /v1/compliance/organizations/{organization_id}/security_posture` accepts none. To find the problem that needs correcting, read `error.message` in the standard Compliance API error body. These three mistakes share one status and type: 400 `invalid_request_error`.